**`/code-review` in Claude Code 2.1.147**

`/code-review` is the name that Claude Code 2.1.147 gave to the command previously called `/simplify`. It reports correctness bugs at a chosen effort level, for example:

```
/code-review high
```

Passing `--comment` posts the findings as inline GitHub PR comments. The old cleanup-and-fix behavior of `/simplify` was removed in version 2.1.147.